# Worked example: an installation setting for a sales group

An administrator of a Claude Enterprise organization wants to give one group its own installation setting on an organization-owned plugin. An installation setting is the Plugins API record of who can use such a plugin. The example uses the Python SDK and an Enterprise Admin API key.

**Finding the target.** The target is either `organization` or a group's `rbac_group_` ID, and other values produce `400`. The administrator calls `GET /v1/organizations/rbac_groups` (scope `read:rbac_groups`) and finds `rbac_group_01F3xQqQzXyWvUtSrQpOnMlK`. A group that is not visible in that list would produce `404`.

**Writing the setting.** `POST /v1/organizations/plugins/{plugin_id}/installation_settings/{target}` needs `write:plugins`. Its body has one mandatory field, `installation_preference`, whose allowed values are `required`, `auto_install`, `available` and `not_available`. In Python, the target is the first argument to `update`.

**Reading it back.** `list` maps to `GET /v1/organizations/plugins/{plugin_id}/installation_settings` and needs `read:plugins`.

```python
import anthropic

client = anthropic.Anthropic()
plugin_id = "plugin_01Hq3vX8kZcN2mB7pR4tY9wL"

setting = client.organization.plugins.installation_settings.update(
    "rbac_group_01F3xQqQzXyWvUtSrQpOnMlK",
    plugin_id=plugin_id,
    installation_preference="available",
)
print(setting.installation_preference)

for item in client.organization.plugins.installation_settings.list(plugin_id):
    print(f"{item.plugin_id}: {item.installation_preference}")
```

The `update` call creates the setting if the group had none, changes it otherwise, and returns the result. Running it a second time with `available` alters nothing.

Results are listed by `created_at` descending. If the plugin still inherits its marketplace's default, the output contains no organization-wide entry, only group settings. The endpoint's `target_type` filter, set to `rbac_group` or `organization`, narrows the list to one kind.